**Q: If Agent Approval Check crashes mid-run, I assume the PR stays blocked rather than slipping through?**

Your assumption holds. Agent Approval Check, the GitHub Action in anthropics/claude-code-action that requires human approvals on agent-authored pull requests, is fail-closed, meaning a failure blocks the merge instead of allowing it. Any unhandled error makes the action exit non-zero, so the required `agent-approval-check` status stays non-success and the PR stays blocked.

The same caution applies to very large pull requests. A PR with more than 100 commits is treated as agent-authored, because the action can't verify the full commit list.